Status 403 on a Claude API call made with a Workload Identity Federation token can mean that the endpoint lies outside what the token was granted. A token minted for inference only (`workspace:inference`), for instance, receives this status when it calls the Skills endpoints. The `scope` field in the `POST /v1/oauth/token` response shows which OAuth scope the matched rule granted. That value comes from the federation rule's `oauth_scope` setting.